Up to 255 characters on a single line make up the label that people read for a Skill in the Anthropic Terraform provider (public beta). No Skill lacks this label, because one created without it gets a value derived from the frontmatter `name` in its SKILL.md. Uniqueness is not guaranteed, so two Skills can carry the same label. The `anthropic_skill` data source returns it in the read-only attribute `display_name`.

```hcl
output "skill_label" {
  value = data.anthropic_skill.example.display_name
}
```